**Can I get Claude to make an Excel file from my phone? I thought that was desktop only.**

It works on phones too. File creation is supported on Claude Mobile, meaning both Claude for iOS and Claude for Android, in addition to the web and Claude Desktop. You can ask for an Excel spreadsheet, PowerPoint presentation, Word document or PDF from the mobile app.

On Free, Pro, Max and Ultra plans you control the feature in the app: open the side menu, tap the gear (or your initials or photo) to reach Settings, select "Capabilities", and toggle **Code execution and file creation** on or off. On Team and Enterprise plans, organization owners can disable the feature in organization settings.